`APITimeoutError` inherits from `Anthropic::Errors::APIConnectionError` in the Anthropic Ruby SDK, so rescuing the parent catches timeouts as well as other failed connections to the Claude API. On both classes, `cause` holds the underlying exception, and reading it shows why the connection failed or timed out.

```ruby
anthropic = Anthropic::Client.new
begin
  anthropic.messages.create(
    max_tokens: 1024,
    messages: [{role: "user", content: "Hello, Claude"}],
    model: :"claude-opus-5-6"
  )
rescue Anthropic::Errors::APIConnectionError => e
  puts e.cause.inspect
end
```